**Training that starts from what teachers said**

A second-grade teacher has sat through several technology workshops that seemed designed by people who never asked teachers anything. She has real worries about bringing AI into her work, along with a few hopes, and she wants training that takes both seriously.

AI Fluency for K-12 Educators, a course on Claude Academy, fits that wish because of what it was built on. The course draws on research with pK–12 educators, and that research covered three things: their actual needs, their concerns, and their aspirations for AI adoption. Anthropic and Teach For America produced the course in partnership.

If a colleague asks her what informed the material, she can say accurately that it draws on research with educators working in pK–12.